Tool poisoning, credential management and runtime security are discussed in two Interest Groups of the Model Context Protocol (MCP) community, so the angle of a question decides where it fits. Threat models and mitigations at the protocol level are the focus of the Security Interest Group. Organizational and governance aspects of the same subjects are the focus of the MCP Enterprise Interest Group.